Alerts for a greenhouse-monitoring agent fire from a middleware layer that inspects response headers only. It pages someone when a diagnostic header says Claude's earlier reasoning was discarded, and lately it has been quiet.

Silence there is weak evidence. When the Claude API drops a replayed `thinking` block under preserved thinking, the contract is the `input_transformations` field in the response body. The diagnosis header is best-effort and unpublished. A drop that arrives without the header is still a drop, and a pipeline reading headers alone misses each one.

Move the alert to the body and read `input_transformations`. That field appears only when the request carries the beta:

```
anthropic-beta: thinking-binding-controls-2026-08-01
```

Without the beta, the response has no `input_transformations` and drops are silent, which is no evidence of a clean history.